**Default workspace of a Linked billing app**

The default workspace is the single workspace in your Claude organization where requests run when they use a customer's own OAuth access token. It is stored in the app's `connection_token_workspace_id` setting. In Linked billing, a Claude Platform beta, the setting is mandatory for every new app. The requirement holds even for an app that never uses customers' tokens and bills only with the operator service account's own credential.